**Security posture endpoint versus Activity Feed: blind spots of each**

The Security posture endpoint and the Activity Feed are both part of the Compliance API, and neither gives a complete picture alone. The endpoint returns current results and keeps no history. The feed can deliver an activity late and does not record every change. As a result, an attestation may be older than the first feed activity for its security control, and in rare cases a change produces no activity whatsoever. Either one can therefore show a change that is absent from the other.